**My Claude Agent SDK app collects tool input from stream events. After a cut-off stream I got `message_stop`, but the tool block never closed. Can I use the JSON I collected?**

Treat it as incomplete. When an Agent SDK stream with partial messages enabled is cut off mid-message, `content_block_stop` (the event that closes a content block) arrives for the block that was open, unless that block is a tool call. An open text block gets its closing event, and an open `tool_use` block doesn't.

The rule for your handler, in Python or TypeScript, is that a `message_stop` arriving while a tool call's block is still open means the call's input is incomplete. You can rely on receiving that `message_stop` from Claude Code v2.1.290, bundled from TypeScript Agent SDK v0.3.290 and Python Agent SDK v0.2.164.